**Q: If my Anthropic PHP SDK middleware resends a request for a custom retry, will the second send go out with stale credentials or an old signature?**

It won't. `$next` runs the remaining middleware chain and sends the request, and the SDK refreshes access tokens and signs or authorizes cloud-platform requests inside the innermost `$next`. Every call you make is therefore signed again, after whatever edits your middleware applied.

The number of calls controls the outcome. Calling `$next` several times sends follow-up requests, which is how a custom retry works. A single call forwards the request normally. Skipping the call entirely lets the middleware return a response of its own, such as a cached one.